`vertex`, `google-cloud`, `aws`, `bedrock` and `foundry` are the Cargo features that enable the cloud platform clients of the Anthropic Rust SDK (the `anthropic` crate, public beta).

| Feature | Module | Platform |
| --- | --- | --- |
| `vertex` | `platforms::vertex` | Vertex AI |
| `google-cloud` | `platforms::google_cloud` | Claude Models on Google Cloud |
| `aws` | `platforms::aws` | Claude Platform on AWS |
| `bedrock` | `platforms` | Amazon Bedrock |
| `foundry` | `platforms::foundry` | Claude in Microsoft Foundry |

`vertex-no-google-auth` and `google-cloud-no-google-auth` leave out the google-cloud-auth crate, and your program then supplies the access tokens.